Current rates and limits are something a finance agent needs to look up, so the Claude Managed Agents × CopilotKit finance assistant quickstart keeps `web_search` enabled. Retrieving arbitrary URLs is treated differently. According to the quickstart's README, that is the classic route by which injected instructions get to the model, and the tool that does it lacks a domain allowlist. The tool switched off on those grounds is `web_fetch`.